**Q: I'm wiring up my first Zoom Contact Center integration. I figured I could work out one set of scopes for the whole product and every endpoint would accept it. Is that how it works?**

A: No, that assumption doesn't match the Contact Center reference in the Zoom plugin for Claude. According to that file, scope names in the Zoom Contact Center API are defined per operation, and they frequently use granular scope names. The reference's endpoint tables show the method, path, summary and operation ID, but they have no column for scopes. Its instruction is to check the Zoom API Hub operation page for the exact scopes before implementation. If you plan to call `listAddressBooks` and `createSystemStatus`, for example, open the API Hub page for each of those operations and note what it requires.